**Q: Our build box runs Windows Server 2016 and we still ship a 32-bit app. I assume the Zoom Meeting SDK is fine with both?**

Yes, according to the Meeting SDK Windows reference in the partner-built Zoom plugin for Claude, found in Anthropic's knowledge-work-plugins repository. It lists Windows 10 or later, or Windows Server 2016 and newer, as the operating system requirement. Both architectures are supported: x86 (32-bit) and x64 (64-bit). Two toolchain requirements also apply. The IDE must be Visual Studio 2019, 2022 or later, and the code must be compiled to the C++11 standard or later. Check your Visual Studio version and C++ standard against those minimums as well.